To get a copy of a Claude organization's data, the Primary Owner of a Team or Enterprise plan works in either Claude Desktop or the Claude web app. The path begins at their initials in the lower left corner, which open a menu containing "Organization settings." Inside those settings is the "Data and privacy" section, and the export is requested there with the "Export Data" button.